**Spending less on generated tokens: which control fits which problem**

Excess output on the Claude API comes in three forms, each with its own control. When an occasional response runs away, a ceiling set with `max_tokens` cuts it off. When everyday responses are longer than needed, the fix is a prompt that states the exact output shape. When the input is unusable and the model should quit early, a sentinel string registered as a stop sequence ends generation. These are the three output token levers in the Claude Cookbook guide "Cost Optimization on the Claude API" (August 9, 2026).